The iOS Reference Map is a reference file in the Zoom plugin, a partner-built Claude plugin kept in the anthropics/knowledge-work-plugins GitHub repository. It covers the Zoom Meeting SDK for iOS and names two upstream locations. The docs are at https://developers.zoom.us/docs/meeting-sdk/ios/, and the API reference is at https://marketplacefront.zoom.us/sdk/meeting/ios/annotated.html. Within the repository, the file lives at `partner-built/zoom-plugin/skills/meeting-sdk/ios/references/ios-reference-map.md`.